**Which Claude Desktop release gave admins a way to list allowed SSH hosts, and what does it look like in JSON?**

That was Claude Desktop v1.40609.0 (2026-08-27), which added two managed configuration keys. `sshHostAllowlist` is the SSH host allowlist, a `string[]` that shipped as Beta. `disableConfigDeprecationWarnings` is a `boolean` that hides configuration deprecation warnings. Those are the MDM key names for plist or registry deployment. In the nested JSON used for a local file or bootstrap remote configuration, they sit under `codeSurface` and `appearance`:

```json
{
  "codeSurface": {
    "sshHostAllowlist": ["<string>"]
  },
  "appearance": {
    "disableConfigDeprecationWarnings": "<boolean>"
  }
}
```

The next release, v1.40609.1 (2026-08-30), made no configuration changes.